On Monday morning a game studio's developers report that Claude Code no longer does anything in the repositories of their art-tools GitHub organization. It worked on Friday. Tomás, the studio's IT administrator, suspects that someone cut the connection over the weekend.

He can check in the Claude Compliance API, whose feed at `GET /v1/compliance/activities` has an activity type named `github_app_installation_unlinked` (object `GitHubAppInstallationUnlinked`). It is recorded when an installation of the Claude GitHub App or the Claude Approvals GitHub App, meaning a GitHub organization or user account where the App is installed, is unlinked from the organization. From then on, the organization's Claude Code features can no longer act on that GitHub account's repositories through that installation, which matches the symptom.

```
GET /v1/compliance/activities?activity_types[]=github_app_installation_unlinked
```